Seeing a record is different from seeing its secret on Claude Platform on AWS. A principal may read vaults but never credential secrets, webhooks but never signing secrets, registered key ARNs and metadata but never encryption key material, and telemetry destinations but never their header values. The same principal can view agents, environments, all user profiles in the account, usage and cost data, and the organization's Activity Feed when the Compliance API is on. This is the access that the `Get*` and `List*` wildcards in managed IAM policies provide.